**Choosing a primitive by asking who is in control**

Before adding a capability to a server that connects Claude to an external service, ask which party should be in charge of it. If control belongs to the model, build a tool. When the application should hold control, expose a resource. Where the user is meant to be in control, write a prompt. These three answers are the selection rule for the primitives of the Model Context Protocol (MCP).